A backend developer at a logistics firm does most of her daily coding inside Claude Code. Her team also cares about code quality and security checks, and she wants that kind of analysis available in the same place where she works.

SonarQube Agent Plugins addresses this. It is a plugin listed in the Claude marketplace, and its stated purpose is to integrate SonarQube code quality and security analysis into Claude Code. The integration takes the form of namespaced slash commands, a guided skill for setting up the SonarQube CLI (command-line interface), and a startup check for CLI wiring.

To get it, she opens the listing at https://claude.com/marketplace/plugins/sonarqube-agent-plugins. The page carries an install option and a "View source" link to the plugin source, which she can read before adding the plugin to Claude Code.